If the research analyst should recall a user's interests and earlier briefs from one session to the next, `sessions.create` can take `resources: [{type: "memory_store", ...}]`. If it should study an open-source repository from the inside, the entry is `resources: [{type: "github_repository", ...}]` instead. The `CLAUDE.md` of the Chat SDK × Claude Managed Agents quickstart offers these as optional extensions, called the memory store and the GitHub repo mount, once the base bot works.